**I removed the request block on a connector through the Claude API, so I figured it would switch on for the members who were waiting. It didn't. Did something go wrong?**

Nothing went wrong. In the Connectors API, a beta for Claude Enterprise organizations, `DELETE /v1/organizations/connector_request_blocks/{directory_connector_id}` does one thing: it removes the organization's Connector Request Block for that directory connector, so members may ask for the connector again. The call leaves everything else as it was. Members who were waiting on the connector go on waiting, and the connector is not enabled. A 200 response tells you only that the block is gone.